# Four wrong assumptions about Managed Agents streams in C#

Each belief below seems reasonable, and each produces a bug in a client for Claude Managed Agents (beta) written with the C# SDK.

**"Calling `StreamStreaming` before sending is enough."** The plain method makes no connection until the code begins to read from it. Earlier events are not delivered to a stream, so a message sent in between can trigger events that the stream never shows. Awaiting the raw-response form connects before anything is sent:

```csharp
using var stream = await client.Beta.Sessions.Events.WithRawResponse.StreamStreaming(session.ID);
```

**"A result always comes after its call."** For a custom tool (one that the client executes), the server's `BetaManagedAgentsUserCustomToolResultEvent` may appear ahead of the matching `BetaManagedAgentsAgentCustomToolUseEvent`. Save every `CustomToolUseID` seen in a result, drop that ID from the calls that were approved and are waiting to run, and skip the call if it turns up later.

**"An error event means the session is over."** A `BetaManagedAgentsSessionErrorEvent` is a reason to log `error.Error.Type.Raw()` and read on. A session that abandons the work follows up with an idle or terminated status event, and a client that exits on the error never sees it.

**"When `await foreach` finishes, the turn has finished."** The enumeration can run out early. The turn counts as complete only after a terminated event, or after an idle event whose stop reason is something other than `requires_action`. Without one of those, the client has to reconnect by opening a new stream, and it must not repeat the user message.